**Q: What is race.jsonl in the Claude Cookbooks, and which models does it pit against each other?**

`race.jsonl`, in the `latency_optimization/results` folder of anthropics/claude-cookbooks, is the final run behind the "Putting it all together" section of the latency optimization notebook. It covers 9 shortlisted model settings: Haiku 5.5 at every effort, Sonnet 5.5 at every effort, and Opus 5.5 with fast mode at every effort.

Each of those model settings ran with prefetch and bigger pages on or off, which gives the run 36 settings in all, over 3 rounds. Prompt caching was on for every line.